A bold cell shaded medium blue (`#BDD7EE`) in the middle of a 5×5 sensitivity table marks the base case, where the middle row and middle column carry the model's base assumptions. The number shown there has to match the implied share price in the valuation summary of the same discounted cash flow model. Both the match and the formatting are rules of the dcf-model skill, which belongs to the model-builder plugin in Anthropic's anthropics/financial-services repository.